**What reaches the model during a cluster binder campaign**

Job status, log tails, and any tables or files the Claude Code session opens are the only things sent to the model; the rest remains on the Kubernetes volume or the Slurm shared filesystem. That stored data, which includes target files, scores, and all candidate sequences and models, counts as confidential when a user works on their own targets. The namespace and storage therefore belong somewhere approved for such material, and the volume should be deleted once the campaign is archived. This guidance comes from the cluster guide of Binder Gauntlet in anthropics/life-sciences.